An 18% higher score across big complex tasks is the headline number in Anthropic's customer story about Legora, a European builder of legal AI tools. The measurement came from Legora's own proprietary large legal evaluation set. Consistency over large tasks and documents and accuracy in following complex instructions were reported as the biggest sources of the improvement. The model that earned the score was Claude Sonnet 4.